**Questions and answers on listing filings with `edgartools`**

These answers reflect the `edgartools-sec-data` skill in the Research Desk workshop (anthropics/cwc-workshops), which uses the `edgartools` Python package to read SEC EDGAR.

*How is a company looked up?*
Import the class with `from edgar import Company` and pass a ticker or a CIK. The resulting object carries `name`, `cik` and `industry`.

```python
from edgar import Company

company = Company("NVDA")              # by ticker (or CIK)
filings = company.get_filings(form="10-K")
latest_10k = filings.latest()
```

*Which forms can `get_filings` list?*
The `form` argument takes values such as "10-K", "10-Q", "8-K" and "DEF 14A", among others. Passing `form="4"` lists Form 4 filings, which report insider transactions.

*What identifies a single filing?*
A filing has `form`, `filing_date` and `accession_no`. Calling `.latest()` on a list returns the most recent filing of that form.

*How does an agent compare this year's risk factors with last year's?*
The 10-K list comes back sorted, so its first two entries are the ones to use. The agent pulls Item 1A from both and compares them, a pattern the skill calls a year-over-year risk-factor diff.

*What if a method or attribute turns out not to exist?*
The skill warns that the API surface evolves. The agent can examine the object through `dir(obj)` or `help(obj)`. It can also fall back to `filing.text()`, the plain text of the whole filing, with targeted searching, and it then notes the fallback in its output.

*How many requests should an agent make?*
Only those it needs. The skill asks agents to be polite to EDGAR and points out that the library caches everything within the session.